**Which feature falls under `resumption-2026-10-08`**

A team that reviews its Claude API traffic may find `resumption-2026-10-08` as the value of the `anthropic-beta` header. Requests with that value use a feature still in beta, governed by the Beta Services section of the Service Specific Terms together with the team's agreement with Anthropic, such as the Commercial Terms of Service. The feature is Resumable Messages, which continues a long Claude response from where it stopped by means of a resumption token.